**How to Start a Project and Add a Provider with the Pixeltable Plugin**

Pixeltable is a plugin in the Claude marketplace on claude.com for building multimodal AI applications with Pixeltable's declarative table framework. It has two slash commands, which are commands typed with a leading slash. One creates a project and the other connects an AI provider.

**Creating the project**

Type the following command:

```
/scaffold
```

This generates a new Pixeltable project from a template. Templates exist for knowledge bases, chat agents, audio transcription, video search, and more. A user who wants to transcribe recordings, for instance, has the audio transcription template as a starting point.

**Connecting a provider**

To bring an AI provider into the pipeline, type:

```
/add-provider
```

The command walks the user through wiring up the provider as a computed column in the user's Pixeltable tables. A computed column is one whose values the system calculates. The walkthrough applies to any supported provider, with OpenAI and Anthropic as two examples.

**Which providers are covered**

The plugin covers integrations with 25+ AI providers. Besides OpenAI and Anthropic, the group includes Gemini, Groq, Bedrock, Together, Fireworks, and Ollama. Those eight names are only part of the 25+ total.